**Q: First time adding web search to a Claude Messages API call. What blocks should my parser expect back?**

For a direct search (Claude calls the tool itself rather than from code), the `content` array typically follows this order:

1. A `text` block in which Claude says that it will search.
2. A `server_tool_use` block with `name: "web_search"`, an `id` such as `srvtoolu_01WYG3ziw53XMcoyKL4XcZmE`, and the search terms in `input.query`.
3. A `web_search_tool_result` block whose `tool_use_id` equals that `id`.
4. Answer `text` blocks, with a `citations` array on the cited ones.

Match each result to its query through that ID pair. To see how many searches ran, read `usage.server_tool_use.web_search_requests`:

```json
"usage": {
  "input_tokens": 6039,
  "output_tokens": 931,
  "server_tool_use": {"web_search_requests": 1}
}
```